Once an NDA triage session in Claude Cowork reflects how your team works, you can keep those standards for future runs through a few minutes of conversation. One option is to save the task as your own skill, and the other is to fold your feedback into an existing plugin skill. The request "Make what we've done in this task so far into a skill, or edit the /review skill with my feedback" covers both, where /review is the contract review skill from the Commercial Legal plugin.